Accuracy and brevity have to coexist when Claude summarizes a legal document. Take a sublease: the summary should state the rent and dates as the agreement gives them, represent its legal concepts and key points faithfully, and reduce the text to essentials while keeping every important detail. The accuracy requirement is the factual correctness criterion, and the requirement to condense without loss is the conciseness criterion.